A scheduled deployment in Claude Managed Agents starts a session directly. In an always-on agent built this way, the scheduled deployment does not go through the event inbox, the durable list of events that a worker reads in order to start runs (periods of agent work). A session is the transcript of messages and tool calls that a run works inside. William Hu's Claude Platform guide "Building always-on agents" describes this behavior.